**Q: My understanding is that "right of access" in the Claude for Manufacturing clause list lets our customer audit the supplier too, not only us. Correct? And what about the other ongoing obligations?**

Correct. In the clause list of the plugin's supplier-quote-request skill, right of access obliges the supplier to permit audits by the plant, by the plant's customer and by the regulator.

Three neighbouring clauses set further obligations. Change notification requires the supplier to notify before it changes its process, a sub-tier supplier or its location. Record retention requires it to hold records for a stated period. Lot traceability requires it to maintain lot identity through its own process, and the skill notes that this is what makes the plant's own lot traceability possible.